Which prompt fixes does a localization agent need? It updates translation files and build scripts across a mobile game's repository, it has just moved to Claude Fable 5.2, and each teammate has a favorite instruction to add.

Evidence should decide. The team runs its longest agentic tasks on Claude Fable 5.2 first and notes every place where the model:

- stops early,
- asks for approvals it doesn't need,
- goes quiet,
- delegates more than the task needs,
- adds to existing code where restructuring was wanted.

Only behaviors that were observed get a fix. Suppose the notes show long silences and one early stop. The team adds text for the silences, measures the effect and the token cost on its own tasks, and then turns to the early stop. System prompt changes go into new conversations only, since resuming a stored one after changing `system` can return a 400 error.